**Code review question: a PR bumps `claude-mythos-5` to `claude-mythos-5-1` and changes nothing in response parsing. Approve?**

Hold it until the parser handles `stop_reason: "refusal"`. Claude Mythos 5, which succeeded the invitation-only `claude-mythos-preview`, ran no safety classifiers, so that stop reason does not occur on it. Code written against it had no reason to include such a branch.

Claude Mythos 5.1 is different. It runs safeguards that depend on the access program your verified organization is in, and a response can end in a refusal. The PR needs a path for that case. Since Claude Mythos 5.1 shares Claude Fable 5.1's API behavior, also look for a forced `tool_choice` (`any` or `tool`), which returns a 400. For new work, `claude-mythos-5-2` is preferred where the organization has access.